# How to map Activity Feed events into a log table

The Activity Feed of Anthropic's Compliance API returns an organization's events as `Activity` records. These steps use one real event to plan the columns of a downstream table.

**1. Fetch a sample.** `GET /v1/compliance/activities` works with any key that carries the `read:compliance_activities` scope, and `limit=1` returns only the most recent event. Holders of a Compliance Access Key or an Admin API key send the request to `https://api.anthropic.com`, put the key in `x-api-key`, and include `anthropic-version` every time.

```bash
curl --fail-with-body -sS \
  "https://api.anthropic.com/v1/compliance/activities?limit=1" \
  -H "x-api-key: $ANTHROPIC_COMPLIANCE_ACCESS_KEY" \
  -H "anthropic-version: 2026-10-21"
```

**2. Separate the envelope from the records.** The response object has four members. Events sit in the `data` array, and `has_more`, `first_id`, and `last_id` stand beside it, so they are not fields of an event.

**3. Assign columns.** For an example chat-creation event:

| Column | Field | Sample value |
| --- | --- | --- |
| Event ID | `id` | `activity_01DeFgHjKmNpQrStUvWxYzAb` |
| Time | `created_at` | `2026-04-10T08:09:10Z` |
| Event name | `type` | `claude_chat_created` |
| Actor kind | `type` inside `actor` | `user_actor` |
| Organization | `organization_id`, `organization_uuid` | `org_01Wv6QeBcDfGhJkLmNpQrSt8` |

**4. Keep the two `type` fields apart.** The top-level one says what happened, and the one inside `actor` says what kind of actor did it. A `user_actor` shows `email_address`, `user_id`, `ip_address`, and `user_agent`.

**5. Store the remaining identifiers.** The `claude_chat_created` example also holds `claude_chat_id` and `claude_project_id`.